**Headquarters banned a file-sharing site; the sales channel disagrees**

A tire distributor's IT developer refused Claude's access to a file-sharing host for the whole workspace. He assumed that a refusal always outranks a permission, yet Claude in the regional sales channel still gets through.

Claude Tag decides such conflicts by level first. When several domain entries (a Bundle's allow or block rules for hosts) or credentials match a request, a channel's Bundles come ahead of its workspace's Bundles. A block entry wins only among matches at the same level.

An allow entry in the sales channel's Bundle therefore overrides the workspace Bundle's block. To keep the host blocked everywhere, the developer has to check every Bundle, including those attached to individual channels. He can read each Bundle's entries and credentials with the Claude Tag API, a beta for Claude Enterprise organizations only.